# Why "Allow for all tasks" is grayed out in Cowork

A logistics coordinator on a Claude Enterprise plan, where Chat and Cowork are separate options, files a help ticket. The "Allow for all tasks" option in Cowork's approval dialog is gray, and a permanent approval he saved earlier no longer works. His IT lead confirms that the organization-wide tool policies allow the tool.

Both symptoms point to **Allow "Always allow" for connector tools** being off in **Organization settings > Capabilities**. On Team and Enterprise plans, while it is off, that option is grayed out even when organization-wide tool policies allow the tools, and previously saved always-allow preferences for write tools aren't honored. Members approve these tools per task until the setting is turned on.

Two cases fall outside the setting: scheduled tasks, and tasks on a member's computer in Automatically approve mode, where Claude keeps working without stopping to ask about each step.